**How does an application know that its Claude agent has gone quiet?**

Before an application can nudge an agent to report progress, it needs some way to notice the silence. On Claude Platform, one answer is a tally kept by the application: it goes up whenever the agent works with tools and says nothing. That number then serves as the basis for a reminder to send an update. The method is counting silent tool-calling steps, shown in the example "Reminding a quiet agent to send progress updates."